A business school student is writing a paper on how software vendors persuade cautious customers to try AI features. She needs a real example in which the place where the model runs shaped the decision.

Anthropic's case study on Benchling gives her one. Life science companies trust Benchling, an R&D platform for biotech, with their most valuable intellectual property: molecules and their associated data. Benchling is built on Amazon Web Services (AWS) infrastructure, so using Claude in Amazon Bedrock kept the AI within the secure AWS environment. Security was a key reason for the choice, alongside model performance. Co-founder Ashu Singhal explained, "The ability to use models that stay within the AWS cloud, that are secured the same way as the rest of our product, dramatically increases our customers' trust in adopting AI."